A dropdown choice, a user role and an organization-level switch together decide whether a Claude Console user sees the area for customer-managed encryption keys (CMEK). At the top of the Data retention page, the menu has to be set to **Organization**. Beyond that, the user's role must include the area, and CMEK must be on for the organization, which the Anthropic account team handles. Failing any one of these hides the section called **Encryption keys**.